The report template of the `oncall-handoff` skill, in Anthropic's claude-tag-oncall plugin, has five sections: TL;DR, Open items, Incidents, Alerts and pages, and Notes for next oncall. A quiet window, meaning a reporting period in which little happened, produces fewer than five. The template also sets a length test: "If the report does not fit on two phone screens, something in it is not carrying its weight."